**We've got a quick classifier and a slow analysis job, and neither sets effort. Does that matter, and what level are they getting?**

It matters, because effort is the parameter that controls thinking depth, latency, and cost. Pick a level for each workload instead of letting two very different jobs inherit a default. What they get today depends on the model. The defaults on the Claude API are:

| Model | Default effort |
| :--- | :--- |
| Claude Sonnet 5.5 | `high` |
| Claude Fable 5.2 | `high` |
| Claude Sonnet 5.6 | `medium` |
| Claude Opus 5.6 | `medium` |
| Claude Haiku 5.5 | `medium` |

A classifier on Claude Sonnet 5.5 with effort unset is therefore running at `high`, and the same request on Claude Sonnet 5.6 would run at `medium`.